A video creator finds a bet on Polymarket with a very high rating and drafts a title suggesting that the bettor knew something secret. Her co-host asks whether the rating supports that accusation.

It does not, by Polywhaler's own account. The rating is the trade score, a 0 to 100 figure that the Polywhaler plugin makes available to Claude. Polywhaler's listing says the score "is about the buy, not the trader". It gives the example that a specialist can score high on a routine bet, and it states that "a high score is not evidence of insider trading."

The score is an algorithmic estimate from public trading activity. Polywhaler says such scores are not findings about any person and not financial advice. She can accurately report that this one buy scored high, but the score gives her no basis for a claim about the person behind the wallet.